**256 host names, one key per CA**

The 256 host names used most recently are the ones whose leaf certificates a TLS-terminating proxy in Anthropic Sandbox Runtime (srt) holds on to. A single key for each certificate authority (CA) is shared among the leaf certificates, which the proxy mints by host name when it decrypts a sandboxed client's tunnel. Both details belong to the srt option `network.tlsTerminate`.